After porting a travel-itinerary service from Python to TypeScript, a developer notices that certain streamed requests now end immediately with a refusal. The old service had quietly handed those same requests to a backup model.

The Claude SDKs' client-side refusal fallback middleware (beta), which retries refusals on models you list, differs by language in one streaming case: a refusal that has no credit token and arrives before any output. Python, Go and PHP retry it. TypeScript, C#, Java and Ruby return it to your code.

The TypeScript port therefore has to expect that refusal. With `betaRefusalFallbackMiddleware()`, the `onError` option is called when a streamed refusal reaches your code, and `kind` can be `no_credit_token`, `chain_exhausted` or `request_failed`. If streaming isn't essential, a non-streaming request is retried on every refusal, token or not.